**Ground rules for an agent eval set?**

The playbook from Anthropic's forward deployed engineering (FDE) team gives six, and they hold wherever the data comes from:

1. Freeze inputs as the agent sees them, with no pre-cleaning or cherry-picking.
2. Match production proportions, so that common paths, edge cases and known hard variants appear in roughly today's mix.
3. Keep the rationale, not just the pass or fail label, since a bare label gives no context for a fix.
4. Version and lock the set.
5. Keep a held-out set of cases that the team does not use while improving the agent.
6. Agree on how sensitive data is handled before any of it moves.